# Questions about work moved from standalone Claude Design to Artifacts

These answers are for Owners on Claude Team and Enterprise plans whose projects and design systems move out of the standalone app at claude.ai/design.

**Will our design systems be visible to the whole organization after the move?**
Some can be. A published design system that wasn't private in standalone Claude Design arrives shared with everyone in the organization.

**What happens to our default?**
If the organization's default design system moves, it becomes the default in Artifacts as well. The exception is when a default has already been set in Artifacts.

**Where can I confirm what is shared?**
Organization settings > Artifacts lists, under Design systems, each design system shared with everyone, along with its owner and last update. Users see these when they start a new artifact, with the default preselected.

**Can moved work be deleted for sitting unused?**
Yes, on an Enterprise plan with a custom retention period. That period can cover artifacts, moved projects and design systems included, and an artifact nobody opens for that long can be permanently deleted. The clock for moved work starts on the day of the move and restarts whenever someone opens or edits the artifact.

**Does a role with standalone access also get the Design template?**
The two are separate capabilities in Enterprise custom roles, so review both. Every artifact template has its own capability, which is also how templates are restricted to specific departments.